**My manager keeps saying "run a cost search" on our Claude app. Is that just finding the cheapest setup?**

Not quite. An eval-driven cost-reduction search looks for a configuration that costs less while quality stays equal or gets better. A cheaper setup that scores worse doesn't meet the goal. Teams usually run this kind of search while migrating from an older Claude model and its prompt to a current model.

The precondition is an eval, meaning a repeatable way to measure your app's quality. The method assumes you have one, since "equal or better" can't be shown without a measurement. If your app has no eval, use a fixed checklist instead: caching, input trim, agent-loop hygiene, output, batch, effort, and the model last.